**Moving the summary off the main path leaves one test alone**

Taking the summary request out of a conversation's path changes when the swap happens, but not how the program decides whether to swap. A response that carries no compaction block must leave the message history exactly as it stands, and only a successful summary replaces the messages that were sent. The regular compaction loop and background compaction (async compaction, in beta on the Claude Messages API for select models) both decide this by checking that the response's `stop_reason` is `"compaction"`.